# The container in programmatic tool calling: reuse, batching and retention

A container is the sandbox in which Claude's code runs during programmatic tool calling, the Claude Platform feature that lets Claude call your tools from code. The feature is built on the code execution infrastructure, uses the same sandbox containers, and requires code execution tool version `code_execution_20260120` or later.

**Within one execution.** Consider an analyst who asks Claude Opus 5.5 to compare monthly totals for twelve stores. Twelve similar lookups are best batched into a single code execution where that is possible. The model is not sampled again between the tool calls inside one execution, and skipping those samples is what lowers latency.

**Across requests.** The analyst then asks a follow-up about the three weakest stores. The two requests are related, so the application should reuse the container from the first one. Reuse maintains state from one request to the next.

**Checking that it works.** Two signals help during debugging. Container IDs, monitored across the conversation, show whether the follow-up ran in the same container or in a different one. The `caller` field on a tool call confirms whether Claude's code made the call, which matters when you expected a batched programmatic run and want to verify that you got one.

**After the work is done.** Container data, which includes execution artifacts and outputs, is retained for up to 30 days. Files that Claude's code wrote while comparing the stores fall under that period. Programmatic tool calling is not eligible for zero data retention.